`SIGINT`, `SIGTERM` and `SIGKILL` are the signals Claude Code uses, in that order, to stop a stdio MCP (Model Context Protocol) server on macOS and Linux. A stdio server is a local process that Claude Code spawns. `SIGINT` goes out first. If the process is still running 100 milliseconds later, Claude Code sends `SIGTERM`, and `SIGKILL` follows after a further 400 milliseconds. Shutdown work such as saving state has to finish within that time. Windows uses a different sequence.